**If `system` has to stay frozen on preserved-thinking models, how am I supposed to load new instruction files partway through?**

Append them instead of rebuilding. On models such as Claude Opus 5.6, regenerating `system` with the date, a mode, or instruction files fails the prefix check, which requires the content before existing thinking blocks to be unchanged. Add your own instructions as a system message, a `role: "system"` entry in `messages`:

```json
{"role": "system", "content": "Follow the team style guide: use metric units."}
```

New values, such as the current date, go in the newest turn. One exception applies: the system-message approach is for instructions you wrote yourself. Text that other people can edit is handled differently, so don't route it this way.